**Forty labels and no priorities**

A customer success manager named Olu hand-tagged three months of complaints for a payroll product and ended up with a spreadsheet of forty labels. In the planning meeting, people argued over minor rows and never reached the big problems. He wants Claude to redo the sorting without producing the same sprawl.

In Claude Cowork, the fix is to put a number range in the feedback synthesis prompt:

```
Cluster everything into 5 to 7 themes
```

The range forces real clustering, meaning related complaints are grouped together instead of listed as a forty-row tag list. Two things follow for Olu. The Voice of Customer brief, his summary of customer feedback for roadmap review, fits on one page. The roadmap conversation also stays on the top signals.